**Q: I'm laying out a cost model for Claude Managed Agents. How many meters do I track, and are they always expressed the same way across platforms?**

Track two: tokens and session runtime. Claude Managed Agents is billed on both dimensions.

The billing unit depends on where you run. On Claude Platform on AWS, the session's token charges and its runtime charges are each converted to Claude Consumption Units at the standard rate. Claude Models on Google Cloud (Anthropic managed) bills usage in Claude Consumption Units too.

Don't confuse Claude Platform on AWS with Amazon Bedrock. On Bedrock, AWS bills Claude Managed Agents usage and Anthropic's listed Managed Agents rates don't apply. Self-hosted Claude Managed Agents is another separate case, priced through your Anthropic account team.